**Building a clean settings folder for Claude Desktop SSH sessions**

Tomás, a lab administrator, must replace `/etc/claude-desktop-ssh` because another account may have altered it and Claude Desktop's SSH remote sessions no longer start Claude Code there. Copying the suspect folder would carry its contents along, so he builds a new one beside it. After reading the warning about lost turns, he runs this as root on the host, with his own number in place of 60:

```bash
case $(stat -f -c %t /etc) in ef53 | 58465342 | 9123683e | 2fc12fc1) ;; *) echo "these lines are not for this kind of /etc"; false ;; esac &&
mkdir -m 0755 /etc/claude-desktop-ssh.new &&
printf '%s\n' '{"unattendedLimitMinutes": 60}' > /etc/claude-desktop-ssh.new/settings.json &&
chmod 0644 /etc/claude-desktop-ssh.new/settings.json
```

If `mkdir` says that `/etc/claude-desktop-ssh.new` exists, he renames that folder and runs the commands again. If the output reads `these lines are not for this kind of /etc`, he stops.